**Help desk reply: "Which AWS route lets us compact with Claude Sonnet 4.6?"**

*Question.* We run a travel-planning assistant on Claude Sonnet 4.6 through AWS and want on-demand compaction, where we send `compaction` and get a summary block back. We are also considering message threads. What are our options?

*Reply.* The feature is in beta (`compact-2026-09-04`), and two of the three AWS routes list your model.

**Claude Platform on AWS: yes.** Its Messages API supports Claude Sonnet 5.6, 5.5, 5 and 4.6; Claude Opus 5.6, 5.5, 5, 4.8, 4.7 and 4.6; Claude Fable 5.2, 5.1 and 5; and Claude Haiku 5.5. Claude Mythos models are absent.

**Amazon Bedrock (bedrock-runtime): yes.** Call the InvokeModel API and put the beta in the request body. The models are Claude Sonnet 5.6, 5.5, 5 and 4.6; Claude Opus 5.6, 5.5, 5, 4.8, 4.7 and 4.6; Claude Fable 5.2, 5.1 and 5; Claude Mythos 5.2 and 5.1; and Claude Haiku 5.5.

**Amazon Bedrock's Messages API: no.** Sonnet 4.6 isn't listed, and neither are Sonnet 5.6, Opus 5.6, Opus 4.6, Fable 5.2 or Mythos 5.2. What it does list is Claude Sonnet 5.5 and 5; Claude Opus 5.5, 5, 4.8 and 4.7; Claude Fable 5.1 and 5; Claude Mythos 5.1 and 5; and Claude Haiku 5.5.

As for message threads, adopting them rules out on-demand compaction. A thread does accept one form of threshold compaction, on Claude Platform on AWS as well as on the Claude API and Claude in Microsoft Foundry.